Two Zoom sites document the Meeting SDK for macOS: the docs, hosted at https://developers.zoom.us/docs/meeting-sdk/macos/, and the API reference, hosted at https://marketplacefront.zoom.us/sdk/meeting/macos/annotated.html. The partner-built Zoom plugin for Claude, which helps plan, build and debug Zoom integrations and lives in the anthropics/knowledge-work-plugins repository, indexes both in a single file. That file belongs to the plugin's Meeting SDK macOS skill and is titled the macOS Reference Map.